**Comparison: two ways to show the same lead**

The scoring guide for the lead-finder skill, part of Anthropic's Small Business plugin, illustrates how a ranked prospect should be shown to the business owner by setting a bad entry beside a good one. The bad entry reads:

```
Ridgeline Property Group — score 8.4
```

The good entry reads:

```
3. Ridgeline Property Group — 6 buildings, 18 miles out.
   Filed a permit for a 7th on Mar 14. Their current HVAC vendor has
   three 2-star reviews this quarter. Contact: Dana Whitfield, Facilities
   Director, direct line verified.
```

The guide's comment on the pair is "Same score. Only one of them gets called." The first entry reports only a number. The second states the rank, the size and distance of the company, a dated trigger, the incumbent vendor's poor reviews and a named, verified contact. Claude is instructed to show rank and reason and to leave out the arithmetic, since owners want to learn why a company is number three and have no wish to see a weighted formula.

The date in the good entry reflects a separate rule. A signal, the skill's term for evidence that something is happening at a company right now, must carry a date and a source. A company described only as "expanding" is a rumor, while a permit filing with a date, cited to county records, is a reason to call this week. Claude must never invent a signal: the guide warns that made-up triggers destroy the owner's credibility on the first call, after which the owner will never trust the skill again.

Dates also settle ties. When two leads score the same, the more recent signal ranks higher, so a trigger from last week beats one from last quarter.